**Could you walk me through a concrete example of webhook-style ticket routing with Claude? The abstract description isn't clicking for me.**

Take Zendesk as the support ticket system. In a push-based setup, meaning one where the ticket system triggers your code, the sequence runs like this:

1. Zendesk sends a webhook event to your routing service.
2. Your service, which wraps your Claude-based routing script, classifies the intent of the ticket.
3. Your service routes the ticket.

For step 1 to work, you need to expose a public endpoint. Zendesk is only an example here. With any ticketing system, the APIs it provides decide whether you use this push-based design or a pull-based one that fetches tickets on a schedule.